When several trainees turn on their cameras at the same moment, Fatima's Windows app for warehouse safety training requests all their pictures back to back, and some requests fail with the number 6.

The Zoom plugin for Claude (`anthropics/knowledge-work-plugins`) covers this in its Windows Video SDK example. Subscribe fail reason 6 is TooFrequentCall: subscription calls, the requests that have the SDK render a user's video in a window, are being made too frequently. The stated fix is to add `Sleep(200)` between calls. The delegate callback `onVideoCanvasSubscribeFail` detects the case:

```cpp
case ZoomVideoSDKSubscribeFailReason_TooFrequentCall:
    std::cout << "Calling too frequently - add Sleep(200)" << std::endl;
    break;
```

In Fatima's loop, the pause goes between successive subscriptions made through `m_videoManager`, the example's `VideoCanvasManager` helper:

```cpp
m_videoManager->SubscribeToUser(user);
Sleep(200);
```